**`EnumSchema` in the SEP-1330 meta-schema**

`EnumSchema` is the combined definition in the JSON meta-schema proposed by SEP-1330, the Model Context Protocol (MCP) proposal on elicitation enums created 2025-08-11. It is a `oneOf` over five definitions:

```json
"EnumSchema": {
  "oneOf": [
    { "$ref": "#/definitions/UntitledSingleSelectEnumSchema" },
    { "$ref": "#/definitions/UntitledMultiSelectEnumSchema" },
    { "$ref": "#/definitions/TitledSingleSelectEnumSchema" },
    { "$ref": "#/definitions/TitledMultiSelectEnumSchema" },
    { "$ref": "#/definitions/LegacyEnumSchema" }
  ]
}
```

Four of them are new and pair single or multiple selection with titled or untitled values. The fifth keeps the older form. SEP-1330 is a historical record, and the current MCP specification governs.